The connector directory in Claude's settings is where users go to connect Claude to FactSet, MSCI or other enterprise data sources. From the directory, admins can authorize connections and bundle them into plugins for their teams. Anthropic gave these directions in "Cowork and plugins for finance," the announcement that introduced the FactSet and MSCI MCP connectors.